`customToolUseId` links a custom tool result to the call that it answers in Claude Managed Agents. Its value is the `id` of the `agent.custom_tool_use` event, for example `sevt_abc123`. In the Anthropic Java SDK, it is set on the builder of `BetaManagedAgentsUserCustomToolResultEventParams`, next to the result content:

```java
BetaManagedAgentsUserCustomToolResultEventParams.builder()
    .customToolUseId("sevt_abc123")
    .addTextContent("All 42 tests passed.")
    .build()
```

The session ID is supplied separately, as the first argument of `client.beta().sessions().events().send(...)`.